An operations analyst has spent a year getting colleagues to log requests in one consistent format. She worries that an AI teammate would ignore her system and report work however it liked.

At Tennr, the team taught Claude Tag (beta), Claude as a Slack teammate, its own ops conventions right in the channel, and Claude adopted them going forward. Anthropic's September 2026 article listed an emoji status legend and a ticket format with numbered tickets, requester, commit link, screenshots, and a live test link. Recruiters filed requests for Tennr's offer portal in natural language, sometimes just a screenshot, and got production changes back within the hour. Abe Griffiths, Tennr's VP of Business Operations and Strategy, said, "Claude Tag is what makes internal tooling viable at all."